**Q: One of our platforms has a built-in assistant that saves every question in my history. I'd guess alts-brief skips that platform, since asking leaves a record behind?**

It does not skip it. The alts-brief skill in Claude for Financial Advisors treats a question put to a platform's own assistant as a read of that platform. The classification holds even where the platform keeps the question in the advisor's own history. In the skill's words, "Asking a platform's assistant is a read." A saved question is therefore never a reason to leave the platform unread when Claude gathers data for an alternative-investments brief.